`bootstrapEnabled`, `bootstrapUrl` and `bootstrapOidc` are the three bootstrap keys that Claude Desktop v1.10628.0 (2026-06-02) added to its managed configuration. They are MDM (mobile device management) keys, deployed by plist or registry. `bootstrapEnabled` is a boolean that decides whether to use bootstrap config, which is remote configuration written in JSON. `bootstrapUrl` is a string with the bootstrap config URL. `bootstrapOidc` is an object holding the bootstrap OIDC (OpenID Connect) parameters.